Switching a raw HTTP script for the Claude API to OAuth involves choosing the right header as well as the right secret. If the script places the token after `x-api-key:`, the API refuses it with a 401 whose error type is `authentication_error`.

```
# Returns 401
x-api-key: <token>

# Correct for an OAuth token
Authorization: Bearer <token>
```

Bearer tokens from OAuth belong in `Authorization: Bearer <token>`.